Unit tests at an internet radio company prove that its hourly fetches of Claude organization events meet edge to edge, so the developer marks the importer complete and inserts rows with no duplicate check.

Clean edges do not guarantee completeness in the Compliance API Activity Feed. An activity indexed after its window has closed sits behind the advancing `created_at.gte` bound and never appears in a later window. Two remedies exist, and both require deduplicating on the activity `id`.

The first widens each new window so that it overlaps the previous one by a few minutes:

```text
previous: created_at.gte=2026-04-20T06:55:00Z  created_at.lt=2026-04-20T08:00:00Z
next:     created_at.gte=2026-04-20T07:55:00Z  created_at.lt=2026-04-20T09:00:00Z
```

The second is a periodic reconciliation pass that re-queries an older window. A unique constraint on `id` in the importer's table handles the repeats either way. `created_at.lt` should still stay at least 1 minute in the past.